At a manufacturing company, a technician is troubleshooting the Claude panel on a Windows PC with a perpetual copy of Office 2019 that still uses the old Internet Explorer engine. He needs to see the panel's errors.

For IE11/Trident, the browser engine that legacy Office 2019/2021 perpetual may use, the debug command of Anthropic's claude-for-msft-365-install plugin points to a tool called IEChooser. He runs it from an admin PowerShell:

```powershell
& "C:\Windows\SysWOW64\F12\IEChooser.exe"
```

IEChooser shows a list of pages, and he picks the page of the Claude Office add-in. An empty list means that the task pane, the panel in which the add-in runs, isn't open yet. He should open the task pane first and then refresh IEChooser. Machines on WebView2 (Chromium) follow a different route, right-click → **Inspect** inside the pane.